A comic-book store's Go inventory assistant is supposed to put a literal `null` in one part of a Claude API request. The developer assigns an empty struct, prints the JSON, and finds that the key is simply gone.

In the Anthropic Go SDK, omitting a field and sending `null` are separate operations. A struct field tagged `omitzero` that holds its zero value counts as omitted, so it is left out. An explicit `null` takes a helper from the `param` package: `param.Null[T]()` for a `param.Opt[T]` field (the type of most optional primitives), and `param.NullStruct[T]()` for a struct. With example types:

```go
p := anthropic.ExampleParams{
	ID:     "id_xxx",
	Origin: anthropic.Origin{}, // omitted from the JSON
}
p.Name = param.Null[string]()       // null instead of a string
p.Point = param.NullStruct[Point]() // null instead of a struct
```

`param.IsNull(p.Name)` and `param.IsNull(p.Point)` both return true afterward.